**I heard the Apollo.io connector for Claude can put contacts into a sequence but has no tool for taking them out again. True?**

No, it lists a tool for each direction. For sequences, which are multi-step series of outreach emails, the Apollo.io connector for Claude lists both `apollo_add_contacts_to_sequence` and `apollo_remove_contacts_from_sequence`. Apollo's listing in the Claude marketplace says contacts are added to existing sequences with the user's confirmation. Contacts, the people a user has saved, have a pair of tools as well: `apollo_create_contacts` and `apollo_update_contacts`. For email accounts, the connector lists `apollo_list_email_accounts`.